**Q: When should we check for existing patterns, and can I turn that check into a reusable command in Claude Cowork?**

Run the pattern consistency audit before any new pattern enters review, so "did we check what already exists" doesn't surprise anyone in crit week. To reuse it, ask Claude to save the audit as a custom skill:

```
Save this as /pattern-audit. It should take a pattern name, search Figma, the codebase, and Amplitude for existing instances, and write the side-by-side with a reuse recommendation to Design-system/Audits/<pattern>.md.
```

You swap in the pattern name each time, and the comparison with its recommendation is written to a file named after that pattern.